Carla, a bookkeeper, noticed that Cowork asked for permission every time she opened an old `.xls` ledger, while a PDF invoice prompted her only once. She suspected a broken setting.

Both behaviors are intended. Cowork asks for permission each time a user opens a Microsoft Office or OpenDocument file that can contain macros, which are small programs embedded in a document. Examples are `.docm`, `.xls`, and `.odt` files.

For other files, Cowork asks at most once per task, the first time the file is opened in another app. Carla can expect the prompt on every opening of the ledger, and no more than one prompt per task for the invoice.